The `audio` block of the example `mediaParams` object, the complete Zoom RTMS media configuration in the partner-built Zoom plugin (Anthropic's knowledge-work-plugins repository), sets six fields. Five of them hold the value 1, each with its own meaning: `content_type` is RTP, `sample_rate` is 16kHz, `channel` is mono, `codec` is L16 (PCM) and `data_opt` is a mixed stream of all participants. The sixth field, `send_rate`, is 20, which stands for 20ms intervals.

```javascript
audio: {
  content_type: 1,  // RTP
  sample_rate: 1,   // 16kHz
  channel: 1,       // Mono
  codec: 1,         // L16 (PCM)
  data_opt: 1,      // Mixed stream
  send_rate: 20
}
```